**Questions from organization members about Claude Console access**

*I tried to log in to the Claude Console and landed on another sign-in page. Why?*

Your organization may use single sign-on (SSO). Members of an organization that has configured SSO for the Console are sent to their SSO provider when they attempt to log in, so in that case the redirect is expected.

*I belong to more than one Console organization. How do I move between them?*

When the organizations are tied to the same email address, you can switch from inside the Console. Your initials appear in the bottom left corner. Clicking them brings up a menu that lists all accounts tied to the email address you are logged in with, and you select the one you want.

*How can I tell which account I'm in right now?*

In that same menu, a check mark identifies the active account.

*My Console login email arrived, yet neither its link nor its verification code gets me in. What should I do first?*

Take note of the error message on your screen. Next, check the Claude status page, which shows whether there are known service disruptions or maintenance activities.

*The status page lists an ongoing system-wide incident. Should I keep trying fixes?*

It's best to hold off. Wait for service to be restored, and attempt further troubleshooting only after that.